A front-end developer at a tutoring company wants students to check their camera, microphone and speakers in the browser before a lesson starts. She is looking for a working starting point built on Zoom's tooling.

The Zoom plugin, a partner-built Claude plugin in Anthropic's knowledge-work-plugins GitHub repository, covers planning, building and debugging Zoom integrations. Its probe-sdk skill includes a JavaScript example called the Diagnostic Page Pattern, which runs device checks with the Zoom Probe SDK. The example imports the `Prober` class from `@zoom/probesdk` and creates one instance at the top of the module:

```javascript
import { Prober } from "@zoom/probesdk";

const prober = new Prober();
```

That single `prober` object is then used by both exported functions, `runDeviceChecks` and `cleanupStream`. The file lives at `partner-built/zoom-plugin/skills/probe-sdk/examples/diagnostic-page-pattern.md`.